Weeks after taping a long conversation with a guest coach, a fitness instructor remembers a good exchange about stretching but cannot recall which session it was in. He wants to find that moment and get a short piece of it onto the video and social channels where his students follow him.

The Riverside plugin in the Claude marketplace covers both halves of that job. Riverside is a podcast and recording platform, and the plugin's listing names four things it lets users do: browse recordings, search transcripts, manage content, and publish clips to YouTube, TikTok, and Instagram. The instructor can browse his recordings, search the transcripts for the stretching discussion, and then publish a clip to any of those three destinations. The plugin is marked Anthropic verified, and its listing is at claude.com/marketplace/plugins/riverside.